`inference.gateway.model_map` is a required setting on a self-hosted Claude Managed Agents server that uses `inference.provider: gateway`. Each key is a model ID that agents can name, and each value is the ID that the model gateway expects for that model. The setting has no environment variable, so it can appear only in the server's YAML settings file. Put quotes around every value.

```yaml
inference:
  gateway:
    model_map:
      <agent-model-id>: "<gateway-model-id>"
```

Replace both placeholders with real IDs.